**How a serializer can silently discard reasoning**

Dropping content blocks with no visible text seems like harmless cleanup when saving a Claude API response. With Claude Fable 5.2, Sonnet 5.5+ and other preserved thinking models, where earlier reasoning is replayed and checked against its original conversation, that cleanup removes thinking blocks from the history. Blank text is the default for these blocks, so the emptiness test matches normal output. A review of storage and replay code should treat any skip on empty `thinking` text as filtering, because the reasoning is held in the block's `signature`.